An open-source contributor has rewritten his branch's history and asks Claude to force-push it. A collaborator may have pushed to the same branch this morning, and he wants to see whether her commits would be lost.

The Blast Radius mod for Claude Code holds `git push --force` and lists the commits on the remote branch that his HEAD doesn't have, which the push would drop. That list uses his last fetch of the remote branch. If he last fetched yesterday, this morning's commits aren't in it, so he should fetch before relying on the report. Without any fetch of the branch, Blast Radius can't list the dropped commits, and it says so.

When the push names no remote, the mod assumes `origin`. A contributor who works with several remotes can name the remote in the command.